**Q: I had Claude fix a typo in a skill under `~/.claude/skills/synced/`. That change gets pushed back to my claude.ai account, doesn't it?**

No, the sync runs in one direction. Claude Code downloads synced skills, the ones enabled for your claude.ai account, and never uploads them. An edit to a file under `~/.claude/skills/synced/` isn't saved to your account, whether you made it or Claude did. A later sync can overwrite or remove the change, so your typo fix may disappear. To change a synced skill for good, update it on claude.ai. The next sync then downloads the new version to your machine.